**Q: I'm using the Claude Cookbook's packaged research agent, `research_agent/agent.py`, which is built on the Python Claude Agent SDK. I want its activity in my logs, not only on screen. Do I have to capture printed output?**

No, the module has a function meant for that. `get_activity_text()` extracts the activity text so that you can pass it to a custom handler, such as one for logging or monitoring. Its counterpart, `print_activity()`, is for watching live: it shows what the agent is doing in real time, and the module imports it from the Cookbook's shared utilities. Use `print_activity()` when a person is following the run, and `get_activity_text()` when your own code should receive the text.